**The shape of a Get Project Usage row**

Get Project Usage (`GET /v1/organizations/analytics/projects`) is a beta analytics endpoint of the Claude API for organizations on a Claude Enterprise plan. It reports activity for projects in the new projects experience; classic projects are reported by `/apps/chat/projects`. A successful (200) call returns a JSON object with two members: a `data` array of rows and a `next_page` value.

The fields of a row sort into a few families:

- **Identity:** `project_id`, `project_name`, `project_status`.
- **Origin:** `created_at` and `created_by`, an object holding `email_address`, `user_id` and a `type` of `user_actor`.
- **Activity:** `message_count`, `distinct_session_count`, `distinct_user_count`.
- **Money:** `attributed_list_price`, `estimated_overage_spend`, `currency`.
- **Optional fields:** `product`, `rbac_group_id`, `rbac_group_name`, `user_id`.

The optional fields are missing for different reasons. `product` names the product that a project's usage bills under. The value is fixed at the project's creation and holds for the project's whole life. It is either `claude_code` or `chat_cowork_unified`, which stands for Chat and Cowork unified. When the product is not known, the field is omitted, and more values may be added later.

The presence of the two identifier fields depends on the request. `rbac_group_id` appears only if the request grouped by `rbac_group_id`; it is a tagged RBAC group identifier of the form `rbac_group_...`, spelled as the spend-limits API spells it. In the same way, the row-level `user_id`, a tagged identifier such as `user_...`, appears only if the request grouped by `user_id`. That field is separate from `created_by.user_id`, which identifies the person who created the project.